Either a table or a listing should show serious treatment-emergent adverse events and those adverse events that lead a participant to discontinue the study intervention prematurely. What a protocol says about safety analysis should also agree with its Section 8.2, Safety and Other Assessments. Both instructions close Section 9.4.4 of the FDA clinical protocol template, which Anthropic's anthropics/healthcare repository holds as an asset of the clinical-trial-protocol skill.